A robotics firm replaces its GitHub tokens on a schedule, and its firmware-refactoring agent has been restarted from scratch each time just to pick up the new one. Claude Managed Agents can rotate the token on an existing session. The mounted repository is a session resource, and the Go SDK's beta namespace updates it by resource ID:

```go
listed, err := client.Beta.Sessions.Resources.List(ctx, session.ID, anthropic.BetaSessionResourceListParams{})
if err != nil {
    panic(err)
}
repoResourceID := listed.Data[0].ID

_, err = client.Beta.Sessions.Resources.Update(ctx, repoResourceID, anthropic.BetaSessionResourceUpdateParams{
    SessionID:          session.ID,
    AuthorizationToken: "ghp_your_new_github_token",
})
if err != nil {
    panic(err)
}
```

The `List` call finds the repository's resource ID. In `client.Beta.Sessions.Resources.Update`, that resource ID follows the context as the positional argument, while the session's ID moves into the `SessionID` field of the params. The replacement token goes in `AuthorizationToken` as a plain string.